**Can I get a one-screen cheat sheet for which Compliance API statuses to retry?**

*I'm on call for an integration I inherited, and I need something short to pin above the error handler.*

Sort Claude Compliance API errors into these groups:

- **400, 401, 403, 409:** no retry until the cause is fixed. A 400 whose `error.details.error_code` is `transcript_page_read_limit_exceeded` must not be resent as is.
- **404:** usually no retry.
- **429:** retry once the seconds in the `retry-after` header have passed.
- **500:** read the `x-should-retry` header before deciding.
- **502, 503, 504, 529:** retry with exponential backoff, but not when `x-should-retry` is `false`. Local sessions temporarily unavailable, a delete not run, and Security posture errors are exceptions in this group.